A request with the wrong scope comes back from the beta Claude Tag API (Claude Enterprise only) with no rate-limit information, since it was turned away before the budget check. A wrong key or wrong headers have the same effect. So does the blanket `404` for an organization lacking the API, and the access error for one that has a restricted compliance configuration or isn't enabled for changes. Past that check, a response of any status describes the relevant read or change budget in `anthropic-ratelimit-requests-limit`, `anthropic-ratelimit-requests-remaining` and `anthropic-ratelimit-requests-reset`.